**I've seen plenty of calendar integrations that only read back my agenda. Can Reclaim.ai in Claude handle anything harder?**

Yes, according to its Claude marketplace listing. The listing says that Reclaim.ai supports complex workflows and gives three examples. The first is finding time to meet with coworkers. The second is resolving conflicts on the user's calendar. The third is helping the user block out time to get work done. The listing introduces these with "like," so they are examples of the workflows it supports. It pairs them with support for Microsoft Outlook and Google Calendar, and it says that any resulting calendar changes are drafted for the user to review.